**Q: If I run `/goal` twice in Claude Code, do the goals stack up? And are there separate commands for viewing or removing one?**

They don't stack. A Claude Code session can have one active goal, which is the completion condition Claude keeps working toward, and setting another replaces the one that was active. There is also only one command to learn, because `/goal` sets, checks or clears depending on its argument:

```text
/goal all tests in test/auth pass and the lint step is clean
/goal
/goal clear
```

The first line sets a goal, the second shows the current state, and the third removes the active goal.